Content creation, localization, outbound prospecting and deal coaching are among the go-to-market (GTM) workflows that one Claude customer's software facilitates with AI. The aim is to take routine tasks off go-to-market teams so that their attention can go to strategy. Anthropic's case study put the platform's users at millions of professionals and said Claude powers many of its capabilities. That platform is Copy.ai.